**An inbox tool that identifies what it returns**

Bare email text in a tool result doesn't have to say who wrote it, and during a running async call Claude sometimes takes such text for that call's real result. To lower the risk, the code behind the tool should state, in that same result, that this is the body of an email from an outside sender. Tickets, build logs and fetched pages deserve a comparable note. Saying where third-party text came from is a Claude Platform practice against prompt injection, though some risk remains.